**Keeping a refactor small, compatible and understood**

Breaking a modernization effort into small pieces means each piece can be tested on its own. If existing code has to keep working with the updated version, say so and ask that backward compatibility be preserved. To understand why a newer pattern is worth adopting, have Claude describe its benefits. These three practices are the recommended tips for refactoring code with Claude Code.